The office of a dive-tour company sits behind its internet provider's carrier-grade NAT. The machine there does have a public IPv6 address, and the developer plans to put that address in the URL of the service that approves staff requests to Claude.

Neither route works for Inference hooks, which only Claude Enterprise organizations can use. The host of an AI security server, the HTTPS service that Anthropic calls for verdicts, needs a publicly routable IPv4 address. Anthropic uses IPv4 even when the host also has IPv6 addresses.

The refusals come in two forms. A URL whose host is an IPv6 address or `localhost` is refused. Private, loopback and carrier-grade NAT ranges are refused at connect time. The service belongs on a host with a public IPv4 address, under a domain that the company controls.